# Upgrade decision guide: do you need to act after Claude Code 2.1.268?

Three behavior changes in Claude Code 2.1.268 depend on your model, your permission rules and your provider. Answer each question in turn.

**Do you rely on task tracking?** The task-tracking tools are TaskCreate, TaskGet, TaskUpdate, TaskList and TodoWrite. From this release they are offered only on Claude 3.x, Opus 4.0–4.7, Sonnet 4.0–4.6 and Haiku 4.5.

- On one of those models, the tools are still offered.
- On any other model, set this environment variable to get them:

```bash
export CLAUDE_CODE_ENABLE_TODO_TOOLS=1
```

**Do your `WebFetch` rules guard artifacts?** Plain `WebFetch` deny and ask permission rules stopped applying to Artifact tool reads and updates.

- If you counted on such a rule to block or gate them, add an `Artifact` rule or `WebFetch(domain:claude.ai)`.
- If your rules were never meant to cover artifact reads and updates, this change calls for no new rule.

**Do you run on Bedrock, Vertex or Foundry?** Sessions on these providers now match first-party sessions in two respects. The system prompt delivers environment, model and settings details as attachments. The tool list stays byte-stable across a conversation, meaning that tools which connect late load deferred instead of rewriting the list.